**Q: I've always assumed one solid example in a Claude prompt is enough and anything more is clutter. Is there ever a reason to add more?**

Yes, there are two clear cases. A single example (one-shot prompting) establishes a pattern, but multi-shot prompting, where you give Claude several input/output pairs, is the right choice when the prompt has to handle various edge cases or when you want to show different types of valid responses. Sentiment classification shows why. One sincere, positive tweet demonstrates the basic pattern, yet it says nothing about a sarcastic tweet whose cheerful wording hides a negative meaning. Adding a sarcastic example labeled "Negative" covers that edge case.